**Q: In the "Claude with Google Cloud's Vertex AI" reminder project, what actually creates the notification?**

The "set a reminder" custom tool does. It is one of three tools you build in this Claude Academy project, and it supplies the mechanism Claude lacks for setting up future notifications. The other two tools, which get the current date and time and add a duration to a date and time, help establish when the reminder should happen, but neither creates it. The course describes Claude in general, naming no model version, as not knowing how to set a reminder, so this tool is needed even when the date is already correct.